Checking an organization invite from the command line takes two shell variables: `INVITE_ID` for the invite's ID and `ANTHROPIC_API_KEY` for the API key. With both set, this curl request to `api.anthropic.com` fetches the invite:

```bash
curl https://api.anthropic.com/v1/organizations/invites/$INVITE_ID -H 'anthropic-version: 2026-10-21' -H "Authorization: Bearer $ANTHROPIC_API_KEY"
```

The route being called is the Claude API's Get Invite endpoint, which belongs to the beta organization endpoints.